A student making his first open-source contribution wants to add an example script to anthropic-sdk-python, the official Python SDK for the Claude API. He has heard that much of the code is produced by a machine and fears that his file will be wiped out.

Most of this SDK is indeed generated from the OpenAPI spec, with hand-written helpers, tool runners, credentials and middleware sitting on top. Three directories, however, are hand-written, and the generator never touches them:

- `src/anthropic/lib/`
- `examples/`
- `tests/lib/`

His script belongs in `examples/`, where the generator will leave it alone. The same would be true of anything he later added under `src/anthropic/lib/` or `tests/lib/`.